**"Newer than the maximum version allowed by your organization"**

Local sessions in the Claude Desktop **Code** tab can fail with an error whose details describe Claude Code as "newer than the maximum version allowed by your organization". This means the desktop app's own copy of Claude Code has passed a version limit your organization set. Note the Claude Code version in the message, then ask your administrator to lift the limit to that version or higher, or to remove it. The limit is set with `requiredMaximumVersion`.